`approve(current)` is the point in a Go stream loop for Claude Managed Agents where your own logic judges a paused tool call. You supply the function. Its parameter is the streamed event, typed `anthropic.BetaManagedAgentsStreamSessionEventsUnion` in the Anthropic Go SDK's beta namespace, and its return value is a `bool`. The answer can come from a person or from a rule in your application, and it should be false when the run is unattended.

```go
func approve(e anthropic.BetaManagedAgentsStreamSessionEventsUnion) bool {
    if !attended { // your own flag
        return false
    }
    return askOperator(e.ID) // your own prompt
}
```